**Append-only integration**

An append-only integration with the Claude API follows three habits:

1. It returns each assistant turn exactly as received, including thinking blocks with empty text.
2. It builds `system` and `tools` once per conversation and resends that copy.
3. It puts each update in a new message at the end and leaves it there.

Such code doesn't cause failures of the prefix check, the test that models with preserved thinking, like Claude Sonnet 5.5, run on resent thinking blocks. It is one of two routes to a single result on every request. The other is setting `prefix_mismatch_behavior`, available under the beta header `thinking-binding-controls-2026-08-01`.